**Turning syntax coloring on or off in Claude Code**

Whether the code blocks in Claude's responses appear with syntax coloring can be switched from the keyboard in a Claude Code session. The switch is reachable in just one place, the picker menu opened with `/theme`. Once that menu is showing, `Ctrl+T` flips syntax highlighting between on and off. Anywhere outside the picker, the key does not affect highlighting.